A patent-search tool shows each strand of an agent's work in its own side panel, with a button to put a finished strand away. The developer must choose permissions for the panel and for the button.

Those strands are threads inside a Claude Managed Agents session. On Claude Platform on AWS, every thread read uses the `GetSession` IAM action, and archiving a thread uses `UpdateSession`:

```text
GET  /v1/sessions/{id}/threads                GetSession
GET  /v1/sessions/{id}/threads/{id}           GetSession
GET  /v1/sessions/{id}/threads/{id}/events    GetSession
GET  /v1/sessions/{id}/threads/{id}/stream    GetSession
POST /v1/sessions/{id}/threads/{id}/archive   UpdateSession
```

`ArchiveSession` looks like the match for the button, but it is the wrong grant. That action authorizes `POST /v1/sessions/{id}/archive`, which targets the whole session. The panel needs `GetSession`, the button needs `UpdateSession`, and `ArchiveSession` can stay out of this policy.